Some privilege questions are left to the attorney. Was an in-house lawyer giving legal or business advice, judged by dominant purpose? Is a third party an agent or common-interest participant, or does their presence waive privilege? Should a part-legal, part-business document be redacted, withheld in full or produced? Was work product made in "reasonable contemplation of litigation," a fact-specific test? Did ambiguous later sharing cause waiver? For each of these, the entry keeps its designation and receives a flag under the privilege-log-review skill, part of the litigation-legal plugin in Anthropic's claude-for-legal repository.